`anthropic.File()` is a helper in the Anthropic Go SDK for Claude Files API uploads. It takes a reader, a filename and a content type, and attaches the last two for the multipart encoding of the upload. Its result goes in the `File` field of `anthropic.FileUploadParams`, a field that accepts an `io.Reader`. Uploading through `client.Files` requires SDK 1.65.0 or later, with no beta header.

```go
// f is an open file
params := anthropic.FileUploadParams{
    File: anthropic.File(f, "upload_me.txt", "text/plain"),
}
```